# Decision Guide: Shaping a Zoom Scribe Integration

These decisions follow the preflight runbook for Zoom Scribe transcription in the partner-built Zoom plugin for Claude.

**Where does the audio come from?**

- From a file or from storage: stay on `scribe`.
- From a live meeting media stream, or from live transcription with no bot: move to `rtms`.
- From a bot that joins the meeting and records it before transcription: chain Meeting SDK Linux first.

**Will a hosted browser UI call fast mode?** Fast mode transcribes one short file and responds immediately with JSON. Behind a hosted browser UI, the runbook prefers an async wrapper, in which the browser uploads once, the backend answers `202` with a request ID, and the frontend polls until the work completes. The wrapper keeps successful transcriptions from being lost to edge or client timeout races. A frontend `504` followed later by a backend `200` is such a race, and the response is to poll by request ID instead of assuming failure.

**Is the input a browser microphone?** Pseudo-streaming means sending short, repeated audio chunks through that same wrapper. The suggested starting point is a chunk size of `5 seconds`, within an acceptable range of `5-10 seconds`, with only `2-3` chunks in flight at once. The runbook warns against treating this as the default production solution for live transcription. A live-audio product, as opposed to a browser demo, or a feature that needs true continuous low-latency media, belongs on `rtms`.

**What will consume the transcript?** Settle whether downstream code expects `text_display`, segments or word-level timings. Before shipping, also decide whether the integration requires channel separation or diarization, which is the attribution of speech to individual speakers.